Read-only SQL is the only kind that an AI app or agent can run against a user's Render Postgres database through Render's connector for Claude. The marketplace listing puts the capability as "run read-only SQL against your Postgres", and `query_render_postgres` appears among the tools it names. The connector is Render's official MCP server, which manages Render infrastructure through natural language.